# Three systems, one roster: where Claude Enterprise membership is controlled

Membership in a Claude Enterprise organization can be shaped from the Admin API, from claude.ai organization settings, and from an identity provider. Knowing the boundaries prevents automation from attempting work that belongs elsewhere.

## The Admin API

Scripts can hand out two organization roles: `user`, a standard member, and `managed`. The same pair applies when creating an invite and when updating an existing member's role. A `managed` member's permissions come from role-based access control, which endpoint paths and scope names shorten to `rbac`. Groups link members to custom roles, and the member receives what the roles on their groups grant. For that reason a key assigning `managed` must hold `write:rbac_groups` on top of `write:members`.

## claude.ai organization settings

Three administrative roles are assigned only here:

* `owner`, an organization owner
* `membership_admin`, who can manage the organization's members
* `primary_owner`, of which there is exactly one

The restriction runs in both directions. The API cannot grant these roles, and it can neither modify nor remove a member who holds one. Groups created in claude.ai are recognizable in API reads by a `source_type` of `direct`.

## The identity provider

Where the organization has configured single sign-on, a person can become a member through it, so invites are not the only entrance. Groups that the identity provider has provisioned carry a `source_type` of `scim`.

## Applying the map

Suppose a ticket asks to make Priya a `membership_admin` and to move Tomas from `user` to `managed`. Priya's change goes to someone working in claude.ai organization settings. Tomas's change is a call to `POST /v1/organizations/users/{user_id}` with a key holding both write scopes, provided the identity provider does not manage roles through advanced SSO or advanced SCIM provisioning, in which case role updates return 400.